Spam and insults have started to show up in the reviews on a hiking-trail app. So far the lone backend developer has handled it with a "report" button and a spreadsheet that she clears on weekends, and the backlog grows faster than she can read it.

What she needs is content moderation, and Anthropic has a use-case guide on that subject for Claude Platform. The content moderation guide supplies techniques and best practices for using Claude to perform content filtering and general content moderation. It belongs to a set of in-depth production guides for building common use cases with Claude.

Filtering unwanted trail reviews falls under content filtering, so she can start there and apply the guide's techniques to her review pipeline. The other guides in the set cover different jobs: ticket routing, customer support agents, legal summarization and commerce agents.